**No stored prompts or responses after a Claude API call returns**

After the Claude API returns its response, an organization can have neither its prompt nor Claude's reply kept at rest by Anthropic. This commitment has limits, since data may still be stored where complying with law or combating misuse makes that necessary, and it reaches only eligible API features. The arrangement that provides it is legacy zero data retention, abbreviated Legacy ZDR.